Lucas runs a research helper that digs through a large legacy codebase, and some runs go on far longer than he wants. He has been killing the process by hand after a while.

A limit can go in the definition instead. The `maxTurns` field of a Claude Agent SDK `AgentDefinition` is a number that caps how many agentic turns the subagent takes before it stops. On reaching the cap, Claude Code hands back the agent's output marked as partial, and Lucas can resume the agent to continue the work. The partial marking needs Claude Code v2.1.246 or later. In the Python SDK the field keeps its camelCase spelling:

```python
explorer = AgentDefinition(
    description="Explores legacy code and reports findings.",
    prompt="You trace how legacy modules fit together.",
    tools=["Read", "Grep", "Glob"],
    maxTurns=15,
)
```